`agents/summarizer.md` shows how little `ant apply` (`ant` CLI 1.30.0 or later) needs in order to create a Claude API agent:

```markdown
---
name: Summarizer
model: claude-opus-5-6
---

You are a helpful assistant that writes concise summaries.
```

The frontmatter, the block between the `---` lines, carries the configuration: here a name and the model `claude-opus-5-6`. The sentence below it is sent as the agent's `system` prompt. No field declares the resource kind, because the command infers "agent" from the `agents/` directory in the path.